**Our identity provider only accepts pre-registered redirect URIs. What do I add for the MCP Inspector CLI, and does the TUI need another entry?**

One entry covers both. The MCP Inspector CLI and TUI (terminal interface) deliberately share this default OAuth callback:

```
http://127.0.0.1:6276/oauth/callback
```

Register it before you use either client on any IdP that insists on pre-registered redirect URIs. The address is served by a dedicated loopback listener, which keeps it from colliding with a web Inspector that is already running. Since the default is predictable, you register it a single time and reuse it. Enter it exactly as written, because an authorization server treats `localhost` and `127.0.0.1` as different URIs.